A music teacher keeps thirty one-page exercises in a single file and wants to hand each student just one sheet. He needs every page saved separately. The splitting recipe in Anthropic's `pdf` skill (anthropics/skills repository) uses pypdf, a Python library whose `PdfReader` opens a PDF and whose `PdfWriter` builds a new one.

```python
from pypdf import PdfReader, PdfWriter

reader = PdfReader("input.pdf")
for i, page in enumerate(reader.pages):
    writer = PdfWriter()
    writer.add_page(page)
    with open(f"page_{i+1}.pdf", "wb") as output:
        writer.write(output)
```

`enumerate(reader.pages)` supplies each page with its index. A new `PdfWriter()` is made inside the loop, so each writer holds exactly one page. That page is written to a file of its own named `f"page_{i+1}.pdf"`, which gives the teacher `page_1.pdf`, `page_2.pdf` and so on.